The finance lead of an outdoor clothing brand wants to know where the numbers in the store assistant's replies come from before she repeats them in a meeting. The merchant agent in anthropics/commerce-agents treats prose and cards differently.

For prose, a figure in the text has to come from a tool result in the same conversation. That is a prompt rule, and eval cases grade it.

For cards, the control is in code. The `present_metrics` component joins each pick from one of four places: the snapshot, a queried series, a campaign or a recorded analysis. Any pick that does not join is dropped with a note. The function responsible is `resolve_metrics` in `merchant_agent/enrichment.py`. As a result, a card never carries a model-authored figure, while figures in the surrounding text depend on the graded prompt rule.